A newly hired product counsel wonders why the quick answers her team gets from Claude reflect this company's habits rather than general caution. She wants to see what those answers are measured against.

In the product-legal plugin of Anthropic's anthropics/claude-for-legal repository, the `is-this-a-problem` skill loads one file and reads its `## Risk calibration` section:

```
~/.claude/plugins/config/claude-for-legal/product-legal/CLAUDE.md
```

That section holds the calibration table. The plugin's first-run interview builds it by connecting to the launch tracker (Jira or Linear), reading ten past launch reviews, and learning what the company actually blocks and what it waves through. The skill describes pattern-matching against that table as its whole point. A question is compared with patterns marked "usually FYI", "usually requires work" or "usually blocks", and the match decides the response.